**We're moving from `computer_20251124` to the newer toolset. How does the fixed per-request token cost compare?**

It goes up. Declaring `computer_toolset_20260801` with its default members adds about 4,500 input tokens to a request, and that figure covers both the member tool definitions and the tool use system prompt.

```json
{"type": "computer_toolset_20260801"}
```

The earlier beta versions of the Claude computer use tool, `computer_20251124` and `computer_20250124`, are counted in two parts: 466–499 tokens added to the system prompt, plus about 735 input tokens for each tool definition. The 735 number was measured with `computer_20250124`. Those two figures apply only to the earlier versions, so replace them in your estimates with the toolset figure once you switch.